Six text channels and the telephone are where a support chatbot can answer customers, by Chatbase's account in its Claude marketplace listing. The text channels are a website, WhatsApp, Instagram, Messenger, Slack and email, served as live chat, while phone calls are taken by AI voice agents. Handing a customer over to a human runs through one of three systems: HubSpot, Salesforce or the platform's own help desk. These are the channels and handoff routes Chatbase claims for its agents.